"Planning begins" and "CM review opens" are the first two milestones of the Model Context Protocol (MCP) release cycle in SEP-3398, accepted on 2026-10-14. CM stands for Core Maintainer. Planning begins 8 months before a specification release, when a roadmap is proposed and feedback is gathered from maintainers and Working Groups. CM review opens 6 months before release, when priorities are published and scheduled reviews of SEPs, the MCP proposals, begin.